A student's growth becomes visible when an assignment leaves room to refine the work. An educator designing for AI Fluency therefore plans chances for refinement as part of the assignment itself. The name for this design principle in the Teaching AI Fluency course on Claude Academy is iteration, one of the three principles that effective AI Fluency assignments emphasize.